The terms for Claude Platform OAuth come from two places. One is the developer's agreement with Anthropic, for example the Commercial Terms of Service (https://www.anthropic.com/legal/commercial-terms). The other is the Service Specific Terms (https://www.anthropic.com/legal/service-specific-terms). Under them, Claude Platform OAuth, which lets people sign in to a product or pay for usage with their Claude account, is offered as a Beta Service, meaning prerelease software that might not be suitable for production use.